**We captured Claude Code's traffic and allowlisted every `anthropic-*` header and body field we saw. That's good practice for a gateway, isn't it?**

It works until Claude Code ships its next capability. A gateway locked to an observed list removes the new header or field, and the capability breaks on the very release that introduces it. If your upstream speaks the Anthropic format, drop the allowlist and forward `anthropic-*` request headers and request body fields unchanged.

One case is different. When the upstream is a non-Anthropic one, such as Amazon Bedrock or Google Cloud's Agent Platform (formerly Vertex AI), the schemas differ, and your gateway is responsible for bridging that difference.